A cautious Team or Enterprise organization does not have to open the network to Claude all at once. Anthropic suggests beginning with no network access, which is the most secure setup even though connectors and artifacts can still send data. Package managers like pip and npm come next, followed by individual domains on an allowlist, chosen by business need. Each step moves toward Claude's most capable state, where it installs packages, fetches real-time data and works with web services. This is the phased approach to network access for code execution and file creation.